**Q: Am I right that the legal-clinic plugin's Illinois file hints at roughly 30 days both for answering a complaint and for a civil appeal?**

Yes, though the triggering events differ and neither figure is confirmed. In Anthropic's Claude for Law School Clinics plugin, the Illinois plausibility-bands file, a placeholder list of typical deadline ranges, gives the answer to a complaint as `[FILL IN — typically ~30 days after service]`, citing 735 ILCS 5/2-602. The civil notice of appeal reads `[FILL IN — typically ~30 days after final judgment]`, citing Illinois Supreme Court Rule 303(a). One period runs from service and the other from final judgment. Both are hints that the clinic's supervisor is expected to verify and complete.